Most good inquiries match the kind of work a business owner takes on but come with no deadline or emergency attached. These need a reply and a booking, not the immediate human routing that an urgent lead gets. The default bucket for such leads is named Qualified, and Claude is told to place them there by the speed-to-lead skill in Anthropic's Small Business plugin.